**We're weighing models for a product that rewrites spoken material. What reason did Pulpit AI give for picking Claude?**

Its stated reason was how Claude handled theology and tone. Andy Waters, CTO of the sermon-to-content company Pulpit AI, was the one who suggested trying Claude. In Anthropic's case study he said: "We chose Claude for its superior ability to parse theological ideas without sounding robotic or obviously written by AI." He also reported what customers said after the change. They noticed the improvement, he said, "noting that Claude sounds human and can adopt the 'voice' of the preacher." These are Waters's assessments, made against an earlier model that often produced robotic-sounding content.